To get one complete, potentially long reply from the Claude API in Rust without handling individual events, stream the request and skip the loop over events. Streaming matters here because the beta Anthropic Rust SDK answers an unstreamed request with a large `max_tokens` value, such as 64,000, with an error. The two calls that do the job are `create_stream(params).accumulate()` followed by `final_message()`.

```rust
// params built with .max_tokens(64_000)
let stream = client.messages().create_stream(params).accumulate().await?;
let message = stream.final_message().await?;
```